**Decision guide: optional arguments of `anthropic_beta_tunnel_certificates`**

In the Anthropic Terraform provider, which is in public beta, the `anthropic_beta_tunnel_certificates` data source lists a tunnel's certificates. Three optional arguments adjust the request, and each answers one question.

**Should archived certificates appear?**
If not, omit `include_archived`, because this boolean is false by default. If they should, set it to true. The `archived_at` attribute of each returned item then separates the two kinds of certificate: it holds an RFC 3339 datetime string for when the certificate was archived, and it is null for a certificate that is still in the trusted set. Expiry is reported in a different attribute, `expires_at`, also an RFC 3339 string, which is `null` when the certificate does not expire. The third timestamp, `created_at`, tells when the certificate was registered.

**Is the whole list needed?**
To fetch everything, leave `max_items` unset. A value of 0 has the same effect, so `max_items = 0` means all items and not none. To limit the fetch, give the maximum number of items wanted, such as `max_items = 5`.

**Does the request need more beta header values?**
The data source sends `mcp-tunnels-2026-06-22` in the `anthropic-beta` header every time, so that value is present without any setting. The provider's own `betas` values are sent as well. Use the data source's `betas` argument, a list of strings, when further values should go into the header on top of those.

| Argument | Type | When omitted |
|---|---|---|
| `include_archived` | Boolean | Defaults to false |
| `max_items` | Number | All items are fetched |
| `betas` | List of String | `mcp-tunnels-2026-06-22` and the provider's `betas` are sent |